**A long tool loop that keeps growing**

Wen's Ruby research assistant calls tools dozens of times per job through the tool runner in the Anthropic Ruby SDK. The conversation gets long, and she has been trimming old messages with her own code between turns.

Version 1.73.0 (2026-09-22) of the SDK added `compact_before_next_turn()` to the tool runner. It is the runner's own method for compaction ahead of the next turn, so Wen can upgrade to 1.73.0 or later and call it on her runner at the point where she now trims by hand.

Two more tool-related features arrived in that release: inline tool definitions and MCP (Model Context Protocol) tool-list pinning. The entry covering those two was marked beta. The `compact_before_next_turn()` entry was listed separately under tools and carried no beta label.